Choosing what happens after a privacy triage is left to the lawyer, who picks from a decision tree of next steps placed at the end of the output. Draft the X, escalate, get more facts, watch and wait, and something else are the five defaults, and they are meant to be adapted to the result just produced because they are only a starting point. The tree is defined under the `## Outputs` heading of the privacy-legal plugin's CLAUDE.md, and the instruction to end with it comes from that plugin's `use-case-triage` skill in Anthropic's claude-for-legal GitHub repository.